**Any hard numbers from companies using Notion's Claude-powered AI?**

Anthropic's Notion case study reports results for three of Notion's customers, two of them as estimates. Osaka Gas estimates a 35% reduction in time spent searching for information. Remote saves an estimated 10 minutes per search across 300 daily queries. For dbt Labs the gain is financial: Notion's functionality eliminated the need for separate AI tools, which saves the company over $35k annually.